**I'm new to patent work and someone suggested adding Patlytics to Claude. What would I actually be able to do with it day to day?**

The Patlytics connector supports four kinds of task. You can describe an invention in ordinary prose and get back the most relevant patents. You can look up the claims of any patent. You can search the scientific literature. And you can pull the patents that your own organization has saved. The Patlytics listing says all of this happens "through structured, predictable tools (not a black box)," meaning each task goes through a defined tool rather than an opaque process.